Twenty dollars is what a hobbyist is willing to spend on speeding up her bedtime-story app, which calls the Claude API. She doesn't want to approve each test separately, and she doesn't want a twenty-first dollar spent.

In `/claude-api latency-optimize`, nothing billed runs without a yes from the user, and naming a budget is one way to give it. Her twenty dollars covers every run that fits inside that amount and nothing beyond it. A run that would exceed it requires asking her again.

The approval has one more boundary. The work may suggest handing over to a sibling guide, such as `build-eval` or `cost-optimize`. Saying yes to that only starts the sibling. Its sign-offs and its billed runs each keep their own yes, so she is asked about them when they come up.